**Q: My longer eval cases keep scoring low and show a run error, even though the plugin seemed to be heading the right way. Are there limits on how long a run can go?**

There are two caps on every `claude plugin eval` case in Claude Code (v2.1.269 or later). `max_turns` limits the number of turns, with a default of `10` and a ceiling of 200. `timeout_seconds` limits the wall-clock time of each run, with a default of `300` and a ceiling of 3600.

Check the turn cap first. A run that reaches `max_turns` is recorded as a run error, and that usually pulls the score down, so give the field generous headroom. Set both in the case's `prompt.md` frontmatter:

```markdown
---
max_turns: 40
timeout_seconds: 900
---
Refactor the parser and explain each change.
```